When Anthropic has verified the identity of a plugin's developer, the Claude plugin marketplace on claude.com shows Verified as that plugin's developer tier. One listing with this tier is the plugin covering the Bitmovin Web Player SDK (v8 and Player Web X), which appears in the marketplace as Bitmovin.